**A refusal message in a channel shared across Grid workspaces**

A refusal message in place of an answer is what `@Claude` returns when the Slack Enterprise Grid workspaces sharing a channel are connected to separate Claude organizations, which carry separate plans and settings. An admin can't change this for a single channel. Nor can one channel be exempted from the rules that apply when all the sharing workspaces sit under the same Claude organization. Claude Tag offers no per-channel override in either situation.